# From Slide Type to Delivery: How the pitch-deck Skill Organizes Its Rules

Anthropic's anthropics/financial-services repository collects reference agents, skills and data connectors for financial-services work. Within its Pitch Agent plugin, the pitch-deck skill transfers source data into existing investment banking PowerPoint templates; it is not meant for creating presentations from scratch. Some of its rules depend on the kind of slide, some apply across the deck, and a closing checklist covers the whole result.

Guidance that depends on the kind of slide lives in a reference file, `reference/slide-templates.md`. That file sets out the data a slide requires, the principles for formatting it, and sample column headers. It treats five common types: Market Definition, Market Sizing/TAM, Competitive Landscape, Financial Summary and Transaction Comparables.

The company logo is governed by rules that span slides. Claude takes the logo file from the materials supplied with the task. When those materials contain no logo, the skill has Claude tell the user so with the flag "[LOGO NOT PROVIDED - please supply company logo]". A supplied logo usually sits at the top-right of the slide, keeps the same size throughout the deck, and must stay clear of the slide's content.

Once the slides are populated, and before they are delivered, Claude verifies them against the Final Quality Checklist. Its items fall under five headings, in this order: Data Accuracy, Content Mapping, Formatting, Template Compliance and Final Step. The logo rules reappear under Template Compliance, where one item confirms that the logo is present and correctly positioned.